A finance manager at a logistics company has been told to cap what the company spends on Claude and to produce a list of every cap already in place before the quarterly review. She wants both jobs done by script.

The Claude API's beta Spend Limits endpoints cover both. They live under `/v1/organizations/spend_limits`, and that one path serves two operations, separated by HTTP method:

```
POST /v1/organizations/spend_limits
GET  /v1/organizations/spend_limits
```

The `POST` request, named Set Spend Limit, sets a spend limit. The `GET` request, named List Spend Limits, lists the organization's spend limits. Her script can call `GET` first to gather the existing limits for the review, then call `POST` on the same path to set a new one. Both operations belong to the beta part of the Claude API.